Marta, an IT administrator, sends all of her company's Claude Code traffic through a server that her team runs. While writing the rollout FAQ, she wonders whether switching off enough features on each laptop would put those sessions on the same footing as sessions with the HIPAA configuration.

It wouldn't. Her server is an LLM gateway, which receives Claude Code requests and forwards them to a model provider. Claude Code sessions that go through a gateway aren't eligible for the HIPAA configuration.

Marta can still restrict features for those sessions. She adds the relevant keys to the managed settings file, which she pushes to machines by MDM, registry policy, or configuration management. Her FAQ should state two limits: the keys don't make a session eligible for the HIPAA configuration, and they don't cover everything that the configuration changes.